**Q: Can I set a default model, a monthly token cap reset, and our own help contact in Claude Desktop?**

Yes. Claude Desktop v20.24353.0 (2027-01-05) added managed configuration keys for all three, plus a usage request link. The MDM keys are `defaultModel`, `inferenceTokenWindowPeriod` (when the token cap resets, either `hours` or `monthly`), `organizationHelpContact` (an internal help contact with a `name` and an `email`), and `usageLimitRequestUrl`. For a local file or bootstrap remote configuration, use the JSON paths instead:

```json
{
  "tokenLimits": { "windowPeriod": "monthly" },
  "models": { "defaultModel": "<string>" },
  "appearance": {
    "usageLimitRequestUrl": "<string>",
    "helpContact": { "name": "<string>", "email": "<string>" }
  }
}
```

Two names change between the forms: `inferenceTokenWindowPeriod` becomes `tokenLimits.windowPeriod`, and `organizationHelpContact` becomes `appearance.helpContact`.